Customer-owned storage determines where a workspace's Sealed Safety Data is kept under Enterprise Frontier Safeguards (EFS), a program Anthropic runs in beta. With it, the data goes into a bucket in your own cloud account. The setup has three broad stages: you create the bucket, you connect it in the Claude Console, and you confirm that Sealed Safety Data arrives in it. For an Amazon S3 bucket, the first use ties it to a single Anthropic organization, and you should treat that tie as permanent.